A freelance data analyst finishes a contract and wants to clear the client's assistant setup off her own Mac. She also uses the same app for personal projects on that computer, and she plans to drag both Claude folders in her home directory to the trash.

The client's setup is Claude Desktop on third-party (3P), and her personal one is standard Claude Desktop. The 3P mode has its own directories for application data and logs, but two folders are shared. On a device that runs both modes, `~/Claude/` and `~/.claude/` also hold standard Claude Desktop's files, so deleting those folders to reset 3P deletes her personal files from the standard mode as well.

A full 3P reset does include deleting `~/Claude/`. Before she does that, she should look through both folders and copy out whatever belongs to her personal work.